**`Proxy-Authorization` header removal in Claude Code 1.0.37**

`Proxy-Authorization` is a header that Claude Code users could once set by way of `ANTHROPIC_AUTH_TOKEN` or `apiKeyHelper`. Claude Code 1.0.37, released on June 30, 2025, removed that ability. The removal covered both routes, so neither `ANTHROPIC_AUTH_TOKEN` nor `apiKeyHelper` could set this header after the change.